The release date of a model is not the date its knowledge runs to. Claude Opus 4.7 came out on April 16, 2026, yet its training data stops at January 2026. January 2026 is also the month through which the knowledge of Claude Opus 4.7 is most extensive and reliable. The first of those January values is called the training data cutoff, and the second is the reliable knowledge cutoff.